**dpa-review and its own earlier reviews**

The `dpa-review` skill in Anthropic's privacy-legal plugin looks for previous `dpa-review` outputs on the same counterparty before starting a new review of a Data Processing Agreement. Its stated reason is that those earlier reviews "set expectations about what was acceptable, what was flagged, and what was settled." The skill adds that a fresh review which silently contradicts an earlier one erodes trust in the work product, so the prior review is checked first.